**Q: I use a keyboard only, no mouse or trackpad. I can move and duplicate things in Claude Design fine, but which shortcut adds a new shape or text box?**

No keyboard route exists for that step. Placing a new text layer, artboard, shape, or note on the Claude Design canvas needs a mouse or trackpad, which is a known limitation. (Artboards are the frames on the canvas that hold layers such as text, shapes, and images.) The workaround is to ask Claude in the conversation, for example "Add a text layer under the heading on the first artboard." After Claude adds the item, your usual shortcuts apply: inside an artboard, Option+arrow keys (Alt+arrow keys on Windows) move or reorder the layer you're on.